**Counting succeeded, errored and pending requests in a batch**

A developer using the Message Batches API to send many Messages requests to Claude can see how many of them succeeded, how many errored, how many are still processing, and how many were canceled or expired. The Claude Cookbook's tutorial of October 8, 2024, using the Python SDK, showed these numbers move from `processing=4` to `succeeded=4` for a four-request batch. All five tallies are fields of the batch's `request_counts` object.

```text
RequestCounts(canceled=0, errored=0, expired=0, processing=4, succeeded=0)
RequestCounts(canceled=0, errored=0, expired=0, processing=0, succeeded=4)
```